On a new MacBook, a bootcamp graduate named Andre tries to get an automated review of his first pull request. The run stops because commands that talk to GitHub are failing.

The Code Review Plugin in Anthropic's claude-plugins-official repository requires the GitHub CLI, the command-line tool called `gh`, to be installed and authenticated. When `gh` commands fail, its README gives three fixes. Andre first installs the tool, which on macOS is done with:

```bash
brew install gh
```

On other systems, the installation instructions are at https://cli.github.com/. Next he authenticates:

```bash
gh auth login
```

The last step is to verify that the repository has a GitHub remote, since the plugin requires a Git repository with GitHub integration.